**Appeal this decision** starts an appeal of a plugin refusal (one version stopped) or rejection (the submission stopped until resubmitted) in Anthropic's directory. To reach it, go to the developer portal at claude.ai/directory/manage and open the plugin from **Submissions**. After selecting **Appeal this decision**, say why the decision should change, write a statement, and finish with **Send appeal**. Replies appear on the appeal's case page.